The scheduling software that a dance-studio vendor sells is C# from top to bottom, and its team wants an agent's shell commands to run on servers the vendor operates. Claude Managed Agents (beta) does this with a `self_hosted` environment: Anthropic runs the agent loop, while a worker process on the vendor's side polls for work and executes the tools.

The C# SDK has no helper for that worker. `EnvironmentWorker` and the poller ship only in the Python, TypeScript and Go SDKs, and are absent from Java, Ruby, PHP, C# and Rust. The team can write the worker in one of the three supported languages or use the `ant` CLI:

```
ant beta:worker poll
```

Neither route is open on Claude Models on Google Cloud (Anthropic managed), which the pre-built workers don't support.